**When Claude does the work itself instead of delegating**

Suppose a Claude Agent SDK application defines a subagent, yet Claude finishes the task in the main conversation without handing it off. One way to correct this is to say in the request which agent should do the job, as in "Use the code-reviewer agent to check the authentication module". Naming the subagent this way is called explicit prompting.

```typescript
import { query } from "@anthropic-ai/claude-agent-sdk";

for await (const message of query({
  prompt: "Use the code-reviewer agent to check the authentication module",
  options: {
    allowedTools: ["Read", "Grep", "Glob", "Agent"],
    agents: {
      "code-reviewer": {
        description: "Reviews code for problems",
        prompt: "You are a code reviewer.",
        tools: ["Read", "Grep", "Glob"]
      }
    }
  }
})) {
  if ("result" in message) console.log(message.result);
}
```